**Your own encryption key for EFS on Google Cloud**

A customer-managed encryption key (CMEK) is an optional part of Enterprise Frontier Safeguards (EFS, in beta) for platforms that serve Claude to end customers on Google Cloud. It gives the platform control over the records in its bucket, which are encrypted copies of prompts and responses: disabling the key cuts off access to them. Disabling has a second effect, because it also stops end customers' requests.